Assistant prefill is the practice of ending the `messages` array of a Messages API request with an assistant turn that the model then continues. Migrating to Claude Haiku 5.5 from any earlier Haiku model means replacing it. The last entry in `messages` should be a user turn:

```json
{
  "model": "claude-haiku-5-5",
  "max_tokens": 16000,
  "messages": [{ "role": "user", "content": "..." }]
}
```